A monitoring tool for the Claude Managed Agents beta that tracks timing and usage should listen for the markers wrapped around activity. Model inference calls are wrapped by `span.model_request_start` and `span.model_request_end`. Evaluation of an outcome (a result the agent is asked to work toward) is covered by `span.outcome_evaluation_start`, `span.outcome_evaluation_ongoing` and `span.outcome_evaluation_end`. These five observability markers are known as span events.